**How do I get Claude's reply piece by piece in PHP?**

*Q: I'm new to the Claude API. My PHP app should handle the reply while it's being generated. What do I call?*

With the Claude PHP SDK (Composer package `anthropic-ai/sdk`), call `createStream` on `$client->messages`. It returns a stream that you walk with an ordinary `foreach`, and each iteration hands you one event:

```php
$stream = $client->messages->createStream(
    model: 'claude-opus-5-6',
    maxTokens: 64000,
    messages: [
        ['role' => 'user', 'content' => 'Write a haiku'],
    ],
);

foreach ($stream as $event) {
    // handle each event here
}
```

The model, the token limit and the conversation go in as the named parameters `model:`, `maxTokens:` and `messages:`. This calling style needs SDK v0.5.0 or later.